Omar maintains software for a manufacturer with thousands of pages of equipment manuals. To answer technicians' questions with Claude on Amazon Bedrock, he finds the relevant passages himself and pastes them into the prompt. He wants to learn how to build that search step into his application.

The "Retrieval Augmented Generation" part of the Claude Academy course "Claude with Amazon Bedrock" matches this goal. Retrieval Augmented Generation is shortened to RAG in the lesson titles. After an introductory lesson, the part covers text chunking strategies, text embeddings, the full RAG flow and implementing the RAG flow.

Four further lessons cover BM25 lexical search, a multi-search RAG pipeline, reranking results and contextual retrieval. Omar can begin with chunking for his long manuals, work through to contextual retrieval, and finish with the part's quiz.